Data retention requirements apply to some models on the Claude Platform, and Claude Fable 5.2 is one of them. A developer who is comparing Claude models should look up each candidate's requirements before trying it, which means the check comes ahead of any test run. The same check is the first step when testing an upgrade to a newer version of a model.